# From arrival to departure: one member's path through Claude Enterprise

Following a single person shows how membership, seats, roles and groups relate in a Claude Enterprise (claude.ai) organization managed with the Admin API.

## Arrival

There are two entrances. A person either accepts an invite or comes in through the organization's single sign-on, if that has been configured. Dana takes the first route.

Her organization's plan has a finite pool of purchased seats, so a seat is committed the moment the invite is created and stays held while it is pending. The administrator cannot pick it. The create-invite endpoint has no seat or tier parameter, and the seat comes from the lowest tier that still has room.

## Role

The invite could name `user` or `managed`, the only roles the API assigns on invites or role updates. Dana starts as `user`.

## Groups

Months later her access should follow her team. Groups tie members to custom roles, the role-based access control that gives group paths and scopes their `rbac` name. Dana is in a group with `source_type` of `scim`, meaning the identity provider provisioned it. A group created in claude.ai would read `direct`. Switching her to `managed` makes the custom roles on her groups the origin of her permissions, so the key needs `write:rbac_groups` on top of `write:members`. The update returns 400 if the identity provider manages roles through advanced SSO or advanced SCIM provisioning.

## Departure

Removing Dana puts her seat back in the pool, as withdrawing the invite or letting it expire would have done earlier. Had she been given `owner`, `membership_admin` or `primary_owner` in claude.ai organization settings, the API could neither change nor remove her.